# Migration memo: a tutoring app outgrows the Bedrock Converse API

Our tutoring app calls Claude through Amazon Bedrock's `bedrock-runtime` endpoint, which exposes two APIs: Converse and InvokeModel. We use Converse today. Two roadmap items need InvokeModel.

**What stays the same.** Students upload worksheets as PDFs. Bedrock supports PDFs for Claude through Converse and through InvokeModel, so uploads are no reason to move and no obstacle to moving.

**Roadmap item 1: new instructions partway through a lesson.** When a student switches from practice to a quiz, we want to give Claude fresh system instructions at that point. Converse takes system instructions through its top-level `system` parameter. Adding them later in the conversation calls for mid-conversation system messages, meaning `role: "system"` entries in `messages`, and those go through InvokeModel. Only select models support them, and Claude Sonnet 5 is not one of them. On an unsupported model we have two options: migrate to a supported model, or keep the instructions in the top-level `system` field.

**Roadmap item 2: summarizing long sessions.** Compaction on demand lets a request ask Claude for a summary. On Bedrock it is in beta, is limited to supported models, and cannot be called through Converse. The response to a summary request holds a single `compaction` content block. Every later request that includes that block must send the `compact-2026-09-04` beta again, so our session code has to track whether the history contains one.

**Plan.**

1. Confirm that our model is listed for Amazon Bedrock (`bedrock-runtime`) for both features.
2. Port the lesson calls from Converse to InvokeModel.
3. Add the quiz-mode system message.
4. Add compaction, with the beta attached to the summary request and to each follow-up that carries the block.